Issues #5 through #13 of the riv2025-long-horizon-coding-agent-demo, the archived AWS re:Invent 2025 coding agent, traced back to one missing environment variable, `CLAUDE_CODE_USE_BEDROCK`. According to the project's CLAUDE.md, the root cause was a Makefile target that overwrites the entire set of environment variables on each run, so anything defined only under `launch` disappears at the next update. That target is `update-runtime-env`, and new variables have to be added to it as well as to `launch`.